A Model Context Protocol proposal that aims to ship in a given specification release needs two things by 2.5 months before that release: Final status and a completed merge. At that moment review ends, and the release scope is limited to Final, merged SEPs, the numbered MCP proposals. SEP-3398, the release cycle proposal accepted 2026-10-14, calls this deadline the soft freeze.